**Q: After updating Claude Code I noticed that Claude doesn't kick off verification or a code review by itself anymore. I think I'm now supposed to ask for those explicitly. Is that right?**

Yes. Claude Code 2.1.215 stopped Claude from running the `/verify` and `/code-review` skills on its own. The skills were not removed, and the change only affects who starts them. You invoke them when you want them by typing either slash command:

```
/verify
```

```
/code-review
```

That was the single change listed in the Claude Code changelog for 2.1.215.